Yuki is the Primary Owner of her architecture studio's Claude Team plan. A software vendor sent her a server address and said it lets Claude work with the studio's project data.

That address belongs to a remote MCP (Model Context Protocol) server, and she adds it as a custom connector. On Team and Enterprise plans, an Owner or Primary Owner begins like this:

1. Go to Organization settings > Connectors.
2. Click "Add."
3. Hover over "Custom," then select "Web."
4. Enter the URL exactly as the provider documents it, including any path, such as `https://example.com/mcp`, and click "Continue."
5. Check the name Claude filled in, because users see that name in the connectors list.

Yuki then reviews the Sign-in method that Claude detected.